**Troubleshooting: a vault is missing from the List Vaults results**

*Symptom.* A call to `GET /v1/vaults`, the beta List Vaults endpoint of the Claude API, succeeds, but a vault that you expected is absent from the `data` array of the response.

The endpoint takes three optional query parameters, `include_archived`, `limit` and `page`. Each has a behavior when omitted that can keep a vault out of a given response.

*Check 1: the vault is archived.* The boolean `include_archived` is `false` unless you set it, so archived vaults are filtered out. Add `include_archived=true` to the query string to have them listed.

*Check 2: the page filled up.* A response holds no more than 20 vaults when `limit` is absent. Vaults arrive newest first, so the older ones are those pushed off the first page. Raise `limit` to see more per request, up to its ceiling of 100.

*Check 3: only the first page was read.* A request without `page` always returns the first page. Look at the `next_page` token in the response, and if it has a value, send that value as `page` in a new request to continue to older vaults.

This request applies the first two fixes at once:

```bash
curl "https://api.anthropic.com/v1/vaults?include_archived=true&limit=100" \
    -H 'anthropic-version: 2026-10-21' \
    -H 'anthropic-beta: managed-agents-2026-04-01' \
    -H "Authorization: Bearer $ANTHROPIC_API_KEY"
```

With more than 100 vaults, check 3 still applies to this request.